MCP Sampling, the Model Context Protocol mechanism for servers to request language model generations via clients, covers three kinds of interaction: text, audio and image-based. A server may also include context from MCP servers in its prompts, and doing so is optional. The feature as a whole is deprecated in protocol version `2026-07-28`, which means new implementations should not adopt it.